**Timeline: Anthropic's Code with Claude Schedule**

This timeline covers Code with Claude, Anthropic's series of developer events, together with Extended, a second event that Anthropic placed on the day after each main event in the same city.

**Before early April.** In-person seats at Code with Claude were allocated by application, because space was limited. Applications then closed. Anthropic invited people to register for livestream access and said that it would send details closer to the event.

**Early April.** Anthropic said that accepted attendees would be notified by email at this point.

**May 6.** Code with Claude was scheduled for San Francisco, the first of the three cities. Anthropic announced a livestream of this event.

**May 7.** The San Francisco edition of Extended was scheduled for the following day.

**May 19.** London was to host Code with Claude, with a livestream also announced.

**May 20.** Extended was set to take place in London.

**June 10.** The Tokyo edition of Code with Claude was scheduled, and it was the third event that Anthropic said would be livestreamed.

**June 11.** Tokyo's Extended event was the last date on the schedule.

The calendar therefore consists of three consecutive-day pairs: May 6 and 7 in San Francisco, May 19 and 20 in London, and June 10 and 11 in Tokyo. The announced livestreams, which let registered viewers watch from anywhere, were for May 6, May 19 and June 10.